**Q: My Zoom Video SDK app on Linux fails with "libQt5Core.so.5: cannot open shared object file". What now?**

Start by checking the library path, then add the SDK library directory to it. The Qt5 dependencies guide in the partner-built Zoom plugin (Anthropic's knowledge-work-plugins repository) gives these commands:

```bash
echo $LD_LIBRARY_PATH
export LD_LIBRARY_PATH=$LD_LIBRARY_PATH:/path/to/lib/zoom_video_sdk
```

The alternative, which the guide recommends, is to set the directory in the CMake RPATH, a run-time library search path stored in the binary. In CMakeLists.txt that means using `set_target_properties(${PROJECT_NAME} PROPERTIES ...)` to give `BUILD_RPATH` and `INSTALL_RPATH` the value `"${CMAKE_SOURCE_DIR}/lib/zoom_video_sdk"`.